**`served_version_id`, set twice**

`served_version_id` in the Plugins API chooses which version of a plugin is served to members. For an organization-owned plugin in a `manual` marketplace that a content scan has withheld, set it twice:

1. Set it to an earlier version whose scan does not withhold the plugin. Members get the plugin back.
2. Set it to your fixed version after that version's scan reads `pass` or `warn`.

Step 1 pins the plugin permanently. From then on, a fix is served only when someone chooses it.